**I'm new to administering Claude for Government. If we switch on telemetry, do people's prompts get exported, and does Anthropic see them?**

By default, no content is captured. What gets added to telemetry depends on **Telemetry content capture**, a setting on the admin portal's **Config** page that applies to all products. You choose among five categories:

- **Prompts**
- **Claude's responses**
- **Tool inputs**
- **Tool results**
- **Full requests and responses**

Captured content goes only to your agency's own OpenTelemetry collector and is never sent to Anthropic. One condition to know: **Tool results** adds tool output only while the beta **Telemetry traces** setting is on, while **Full requests and responses** can carry tool output either way.